# `match.methods` in Create Bundle Domain

`match.methods` is an optional field in the body of Create Bundle Domain, the beta Claude API endpoint that adds an allow or block network rule to a Claude Tag Bundle. It lists the HTTP methods that the rule covers, chosen from `GET`, `HEAD`, `POST`, `PUT`, `PATCH`, `DELETE` and `OPTIONS`. The default depends on the action: `GET`, `HEAD` and `OPTIONS` for an allow, and every method for a block. A null value covers every method, `POST` and `DELETE` included.

```json
{
  "action": {"type": "block"},
  "match": {"hosts": ["example.com"], "methods": ["PUT", "PATCH", "DELETE"]}
}
```